A support lead at a small accounting software company spends Monday mornings deciding which new GitHub tickets are defects, which are wishes and which are repeats. She wonders what instructions an automated sorter should get.

The triage prompt in the Claude Code Action solutions guide is a starting point. Claude Code Action runs Claude Code inside GitHub workflows, and this example gives Claude four tasks once it has read a new issue:

```
1. Determine if it's a bug report, feature request, or question
2. Assess priority (critical, high, medium, low)
3. Suggest appropriate labels
4. Check if it duplicates existing issues
```

The kind of issue has three possible answers, and priority has four levels. Repeats get one more instruction at the end of the prompt: "If it appears to be a duplicate, post a comment mentioning the original issue." She can copy these lines into the `prompt` input of `anthropics/claude-code-action@v1`.